An email marketer at Anthropic has posted a draft for review and is unsure what comes next. Will she get a vague rejection, and when does a lawyer step in?

In Anthropic's marketing legal review Slack channel, the first response comes from Claude Tag, which brings Claude into chat tools like Slack. If there are flags, meaning problems it has spotted in the asset, Claude Tag lists them with specific instructions on how to address each one, and it works directly with the requester to do so. Some issues still need legal sign-off after that. For those remaining issues, Claude Tag tags the appropriate product counsel, who can quickly review the flagged statements.

So the marketer works through her flags with Claude Tag first, and counsel handles what is left. Anthropic described this process in its August 28, 2026 post "How Anthropic employees use Claude Tag."